Creating, updating, listing and searching Conquest plans from within Claude are each covered by a separate tool. In that order, the tools are `create_plan`, `update_plan`, `list_plans` and `search_plans`. Together they make up four of the 21 tools offered by the Claude marketplace plugin that links Conquest with Claude, the Conquest MCP Server.